An operations analyst at a logistics company is documenting what one set of access grants gives Claude in the team's Slack. She requests the object by its identifier, but the response says nothing about repositories or allowed hosts, and she wonders whether the object is empty.

It may not be. In the beta Claude Tag API, Get Bundle returns a single Bundle without the things that Bundle grants:

```
GET /v1/organizations/claude_tag/bundles/{bundle_id}
```

The grants come from four separate endpoints. Get Bundle Plugins returns its Plugins, Get Bundle Repositories its repositories, List Bundle Credentials its credentials (never with a secret), and List Bundle Domains its domains. To finish her inventory, she calls each of them:

```
GET /v1/organizations/claude_tag/bundles/{bundle_id}/plugins
GET /v1/organizations/claude_tag/bundles/{bundle_id}/repositories
GET /v1/organizations/claude_tag/bundles/{bundle_id}/credentials
GET /v1/organizations/claude_tag/bundles/{bundle_id}/domains
```